Omar, a data analyst, has drafted a regular expression meant to flag wide-open permission changes. He wants to know whether it matches a sample command without having Claude Code run that command.

The `/hookify` command file of the hookify plugin, in Anthropic's claude-plugins-official repository, gives a one-line test for the terminal:

```bash
python3 -c "import re; print(re.search(r'pattern', 'test text'))"
```

Hookify rule patterns use Python regex syntax, so Python's `re` module is the matching tool to try them with. The word `pattern` is replaced by the rule's regular expression, and `test text` by a sample of the command or code that should trigger the rule. Omar's version is:

```bash
python3 -c "import re; print(re.search(r'chmod\s+777', 'chmod 777 reports'))"
```

The printed result shows whether the search found a match. The command file lists this test among its steps for a rule that doesn't trigger after creation.